Organizations that use the HIPAA configuration or zero data retention cannot use one experimental Claude Code feature, and gateways do not offer it either. Anthropic's November 12, 2026 announcement placed it in interactive terminal sessions, for users with a Claude subscription or a Claude Console account. Four models support it: Claude Opus 5.5, Claude Sonnet 5.5, Claude Haiku 5.5, and Claude Fable 5.2. The feature with these limits has Claude write JavaScript that makes several tool calls in one step, and it is called Code Mode.